Lucien administers the Claude organization at a design agency with four other admins. Membership grew by a dozen people last month, and he'd like to know how often an admin said yes to someone asking to join, without polling his colleagues in chat.

Claude's Compliance API activity feed logs those decisions. The activity `org_join_request_approved` records that an admin approved a request to join an organization:

```
GET /v1/compliance/activities?activity_types[]=org_join_request_approved
```

Each record has an `actor`, plus optional `id`, `created_at`, `organization_id` and `organization_uuid` fields. Lucien counts the records, paging until `has_more` is `false`. Related events use other types: `org_join_request_created` when a user requests to join, `org_join_request_dismissed` when an admin dismisses a request, and `org_join_request_instant_approved` when a request is instantly approved.